**We've built our own agent setup and don't want to swap it out. I believe Subtext isn't tied to Claude Code alone. Can you confirm, and how is it priced?**

Confirmed. Subtext, the session replay plugin in the Claude marketplace, works with Claude Code or with any MCP-compatible agent, meaning any agent that can call tools over the Model Context Protocol. You bring your own agent harness, the software that runs your agent, and Subtext supplies the session context. Its listing describes a code-first install and self-serve signup. On cost, Subtext has a free tier, which the listing calls generous, and usage-based pricing.